**Where are the commands that grant access on Google Cloud?**

A self-hosted Claude Managed Agents server that stores vault credential secrets in Google Cloud Secret Manager, selected by `type: gcp_secret_manager` in its `secret_store` settings, proves its identity to Google Cloud by the method that it uses for inference. It still has to be granted access to the secrets under its prefix. That grant consists of commands that you run, and they are written in the comments of `iam/gcp-secret-manager-role.yaml` in the archive.